Each of the three access tiers on claude.ai's Security posture page builds on the one below it. **Can view** lets a member see the page and nothing more. **Can manage** adds attesting and clearing attestations. **Owner**, **Primary owner**, or a custom role with **Owner access** adds turning the page off and on. The two lower tiers are settings in the **Security posture** row of a custom role's **Admin permissions** tab. Custom roles give access only to members whose role type is **Custom**, and only where Security posture is available to the organization.